For AWS's own introduction of Claude Sonnet 4.5 on Amazon Bedrock, the place to look is the AWS blog. Readers working with Claude models on Bedrock can reach the relevant post at https://aws.amazon.com/blogs/aws/introducing-claude-sonnet-4-5-in-amazon-bedrock-anthropics-most-intelligent-model-best-for-coding-and-complex-agents/. AWS published it, and it is titled "Introducing Claude Sonnet 4.5 in Amazon Bedrock".